A developer working on a huge monorepo added an "approve everything here" button that answered a permission prompt with one rule per file, several thousand in all. The user clicked approve, yet the agent behaved as though it had been refused.

The answer was too large. In version 0.3.295 of the TypeScript Claude Agent SDK, a permission answer whose `updatedPermissions` list held over 4,096 updates, rules and directories began counting as a denial. Version 0.3.296 extended the same parsing to permission answers that arrive after a restart: over 4,096 `updatedPermissions` entries counted as a denial there too, and a malformed list was ignored as a whole.

He needs to keep the total at 4,096 or fewer and make sure the list is well formed, whether the answer is delivered live or after a restart.